**Why each turn of an agent loop costs more input than the last**

An agent that calls tools through the Anthropic Python SDK tool runner resends everything said so far on each tool use: the original instructions, earlier messages and every previous tool result. When nothing is summarized or removed, the input gets steadily larger turn by turn. The November 24, 2025 Claude Cookbook tutorial on automatic context compaction measured this on a five-ticket customer service queue, where 37 turns consumed 204,416 cumulative input tokens. The tutorial's name for this behavior of an uncompacted agent is linear token growth.